**A server I never added showed up in Claude Code and `claude mcp remove` says my organization provides it. I don't need it. How do I get rid of it?**

You can't remove or edit it, but you can switch it off for yourself. Your administrator delivered it through `managedMcpServers`, a managed setting (v2.1.259 or later) that gives every user certain remote MCP servers, which is why `claude mcp remove` answers that way.

Open `/mcp`, find the server under **Managed MCPs**, and turn it off there. That affects only you.

Adding your own entry with the same name won't override it. When `managed-mcp.json` isn't also deployed, Claude Code saves your entry but doesn't use it while the provided one is present.